**Q: The MCP Inspector just says "Error executing tool find_available_rooms". That's it, no reason at all. Where do I even look?**

Look in your MCP server's log. A generic message like that doesn't carry the cause, but the log does. One situation that produces it is a backend API being down: with the booking API unreachable, the Inspector shows only "Error executing tool find_available_rooms", while the server's log reads "All connection attempts failed".

Where the log appears depends on how you launched the Inspector. In the browser, open the Console tab. If you ran it with `--cli` on the command line, the log shows up in the terminal.